**Consistent controls from individual Claude users to agentic integrations**

Claude is adopted in several forms inside an organization, ranging from individual users to managed deployments and agentic integrations. Applying consistent governance and security controls to all of them is the purpose of Glow's integration. Glow takes in the activity feed, the stream of events exposed by the Claude Compliance API, and uses it to fill out its view of AI adoption and security posture across the organization's Claude workspace. Anthropic offers that API to Claude Enterprise plans and Claude Platform customers.